**Reaching Vertex AI from Claude Code through an identity provider**

An organization whose workforce pool grants project access to identity provider accounts can have Claude Code 2.1.345 or later sign developers in with those accounts. Older versions require developers to bring their own Google Cloud credentials. Both browser and terminal need to reach the identity provider, and the terminal additionally needs `sts.googleapis.com`. Registering the terminal's redirect URI is required when **Workforce Identity sign-in flow** is empty or `browser`, while `broker` requires allowing browser sign-in first. In the Enterprise Admin Console, the **Connection** page shows this as **Vertex AI** with **Workforce Identity**, called in-app Workforce Identity sign-in.